**An empty trace view does not prove that a key is idle**

No spans in the observability platform can still mean real Claude API traffic. Whoever sends a request can switch off the sampled flag in the `traceparent` header to omit its OpenTelemetry spans, and span delivery is only best effort anyway. To check what a Developer API key has consumed, for example when a leak is suspected, use a record that includes requests without spans. The Usage and Cost Analytics API counts them, typically within 4 hours, and breaks usage down per key when grouped by `api_key_id`.